### Confirming that a session is in MCP compatibility mode

You may want proof that Claude Code (v2.1.323 or later) is using compatibility mode, the state set by `MCP_SDK_GENERATION=v1` in which Model Context Protocol (MCP) servers get the older handshake and looser sign-in checks. The evidence is in the debug log. For a session with an MCP server, launch Claude Code as `claude --debug-file /tmp/claude-debug.log` and open the file that it writes. The marker of compatibility mode is the suffix `(source: env_v1_compat)`, found at the end of the line containing `mcp runtime arm`.